The Post-hoc Analyzer agent in the skill-creator plugin reads the execution transcripts of both the winner and the loser of a blind comparison, then compares their execution patterns. It asks how closely each run followed its skill's instructions and what tools were used differently. It also looks for the places where the loser diverged from optimal behavior, and checks whether either run encountered errors or made recovery attempts.